**Does Claude treat a Skill I wrote any differently from Anthropic's Excel or PDF Skill?**

No. The pre-built Agent Skills from Anthropic (PowerPoint, Excel, Word, PDF) and the custom Skills you create work the same way. Two conditions apply to both kinds. The Skill has to be available in your environment, and it has to be relevant to the request. When both hold, Claude uses the Skill automatically. A request about a spreadsheet can bring in the Excel Skill, and a request about your team's style rules can bring in a custom Skill that covers them. In the Messages API, making a Skill available means listing it in `container.skills` and including the code execution tool.